Tomás built a custom video tutoring app on one of Zoom's developer kits, where a single token was enough and raw media was directly available. He now has to write a server bot that joins other organizations' meetings, and he wonders what changes.

His old kit was the Zoom Video SDK, and the new one is the Zoom Meeting SDK for Linux. The meeting-sdk/linux skill in the partner-built Zoom plugin (anthropics/knowledge-work-plugins on GitHub) lists three differences that affect him:

- **Authentication:** the Video SDK uses a JWT only. The Meeting SDK for Linux uses a JWT plus an OBF or ZAK token for external meetings.
- **Recording control:** the Video SDK offers direct raw data access. The Meeting SDK requires a call to `StartRawRecording()` first.
- **Platform:** the skill lists the Meeting SDK (Linux) as Linux only, and the Video SDK as running on Windows, macOS, iOS and Android.